**Q: I'm not a member of any MCP group. Am I shut out of their work, and can I still put forward a spec change?**

You are not shut out. In the Model Context Protocol (MCP) project, taking part in a working group's or interest group's work does not depend on being a member, and you can be active in as many groups as your time allows. Spec changes do have a condition attached. A Specification Enhancement Proposal (SEP) must first be discussed with the relevant working group, and that working group must agree to sponsor it. Both steps have to happen before you mark the SEP's pull request ready for review.